**How Claude decides to call an MCP tool**

*Q: How does Claude know when to use one of my MCP tools? Does the user have to name it?*

Claude decides from the tool's description. In Claude Code, Claude reads the description of each tool on the MCP server and calls a tool when the task needs it. A person can ask Claude to use a specific tool, but naming it isn't required. Take a room booking server with `find_available_rooms`, which lists the rooms available at a given time, and `book_room`, which books one. A message such as "Book a room for our team meeting next Monday at 10 a.m." mentions neither tool, and Claude calls both to complete the task.